The Founder's Playbook, Anthropic's guide for AI-native startups, calls a security review before any user touches the app or solution "the minimum responsible threshold" for releasing a minimum viable product (MVP). Its reasoning is that shipping a live MVP to real users means real data, real exposure and real consequences if something goes wrong. The guide adds that slighting security is not new to AI-native projects: bootstrapped startups in every era often delayed it until late in the build, sometimes until the verge of production launch.